**Q: I've handled plenty of throttled APIs, so I'm parsing Zoom's `Retry-After` as a number of seconds. Safe?**

Not according to the rate limiting guide in the Zoom plugin from Anthropic's knowledge-work-plugins repository. It describes `Retry-After` as an ISO 8601 datetime for when the daily limit resets. The per-second limit uses a different header, `X-RateLimit-Reset`, which holds a Unix timestamp.

The guide's two HTTP 429 examples show the pairing. The per-second response includes these headers:

```
X-RateLimit-Type: QPS
X-RateLimit-Reset: 1705312800
```

The daily response includes these:

```
X-RateLimit-Type: Daily-limit
Retry-After: 2025-01-20T00:00:00Z
```

Parse `Retry-After` as a date and compute the wait from the current time.